The cold-start-interview skill of the commercial-legal plugin, in Anthropic's claude-for-legal repository, is a conversational setup interview that learns a contracts team's practice and writes it into a practice profile. Part 1, which covers the team, closes under the heading "What hurts right now?" Claude asks what lands on the user's desk that makes them groan. It then asks where the bottleneck actually lives: in review time, in negotiation cycles or in chasing approvals.